**Matching sample values to external key fields**

The value `ekey_01SDCCSbTxrXDpWc1phhtcfK` is the `id` of an external key in the sample output of the Claude API. In the same object, `prod-us-key` is the `display_name`, `us` is the `geo`, `{"type": "attached"}` is the `attachment`, and `uprof_01SDCCSbTxrXDpWc1phhtcfK` is the `user_profile_id`. Two timestamps fill `created_at` and `updated_at`, a nested object fills `provider_config`, and `external_key` is the `type`. This object comes from the example response of List External Keys, the beta endpoint at `GET /v1/organizations/external_keys`.